The issue triage example for Claude Code Action, Anthropic's GitHub action for running Claude Code on PRs and issues, gives Claude very little issue data up front. The only context values in its prompt are the repository name and the issue number, and Claude then reads the issue itself. The guide's stated reason is that anyone who can open an issue controls its title and body.

```yaml
prompt: |
  REPO: ${{ github.repository }}
  ISSUE NUMBER: ${{ github.event.issue.number }}

  Read this new issue with `./scripts/gh.sh issue view`, then:
```